# Choosing between `auth` and `agent_token_header`

In self-hosted Claude Managed Agents, an agent identity token is a short-lived JWT that your server signs to name an agent to an MCP server. Two fields on an agent's `mcp_servers` entry can send it. The choice depends on whether the MCP server should also receive a vault credential, a secret stored in a vault.

| Field on the entry | `Authorization` header | `Agent-Identity-Token` header |
|---|---|---|
| `auth` | `Bearer <token>`, in place of a vault credential | Not used |
| `agent_token_header` | The vault credential | The token, without a `Bearer` prefix |
| Neither | The vault credential | Not used |

**Choose `auth` when the token alone should identify the agent.** Each tool listing or tool call gets a newly signed token.

```yaml
    auth:
      type: agent_token
      audience: https://mcp-gateway.example.com
```

**Choose `agent_token_header` when the receiver needs both.** It replaces `auth` in the entry, next to `type: url`, `name` and `url`.

```yaml
    agent_token_header:
      audience: https://mcp-gateway.example.com
```

**Token handling is the same either way.** The Managed Agents server withholds the token from the model and from the worker, the process that runs the agent's shell and file tools. When an MCP server repeats the token verbatim in an answer, the Managed Agents server substitutes `[agent token removed]`.

**Vault secrets get no such substitution.** This matters when you pick `agent_token_header`, because the MCP server then receives the vault credential as well. A secret stored in a vault stays in a tool result even when the MCP server does nothing more than echo it back.